A working cluster with `helm` and `kubectl` access covers only one of five needs when deploying Claude Platform MCP tunnels, a research preview. The cluster must also be allowed to open outbound connections, and at least one MCP server has to be running where the cluster can reach it, at an address you will enter in `gateway.config.routes`. Beyond that, the deployment needs a method of authenticating to the Tunnels API and a tunnel to attach to, although programmatic access lets the install create the tunnel itself. Together these form the prerequisites of the Anthropic Helm chart.